**Q: My understanding was that anything configurable in a Messages API call can also be configured on a Claude Managed Agents agent. So I can pin reasoning to 5,000 tokens there too, right?**

That doesn't hold for thinking budgets. Setting `budget_tokens`, the per-request reasoning budget of the deprecated extended thinking feature, is possible only on the Messages API. Managed Agents gives you no way to choose a number like 5,000.

What happens in Managed Agents depends on the model. On Claude 4.5 models, it turns on manual thinking itself with a fixed budget that you can't change. On newer models, it uses adaptive thinking. The control to reach for is effort, which you set on the agent's model.